**When the feedback service rejects a Claude Code session's credentials**

A feedback report can fail because the credentials attached to the session were refused. Claude Code shows this as `Couldn't send feedback` with one of two continuations: `: the server did not accept the credentials this session uses`, or `: the sign-in this session uses is not allowed to send feedback`. To find out which login, token, or API key was presented, type `/status` at the Claude Code prompt.